Six services stand between an aquarium supplies shop and a complete shopping assistant: catalog, cart, preferences, orders, policies and fulfillment. The owner only wants to learn whether hobbyists find the right filter faster by describing their tank in a chat, and the developer fears he must integrate everything before anyone can try it.

He does not. In Claude for commerce, Anthropic's open-source blueprint for shopping and merchant agents, the shopping agent reaches a store's systems through a single backend interface that the developer implements. A pilot can implement search and product details and stub the rest, meaning the other methods get placeholder implementations for now. He connects those two parts to the real catalog, which is what the owner's question depends on, since the agent states products, prices and availability only from tool results in the conversation. Cart and order integration can follow the pilot.